An empty translation queue leaves up to three steps in Anthropic's Claude Code Migration Kit. Compiling comes first: a survey build leads to a machine queue and then to fixers who have no compiler access, unless this Step 4 was already dissolved into Step 3, in which case it is skipped altogether. Running the code (Step 5) means hello world and smoke. Matching behavior (Step 6) uses an inherited suite burndown or a parity referee against the old code. The `code-migration` skill runs the compile step through `prompts/05-survey-build.md`.